**`processWrapper` in Claude Code**

`processWrapper` places a corporate launcher command in front of the background processes Claude Code starts. It works on macOS and Linux, goes in user or managed settings only, and requires Claude Code v2.1.210 or later. The value is a string argv prefix, such as an absolute path with optional arguments. Claude Code appends its own command line when it runs the launcher, which must `exec` into Claude Code and follow the launcher contract. Unset by default, it leaves background processes unwrapped.

```json
{
  "processWrapper": "/opt/corp/launcher --profile claude"
}
```